A game studio hosts its own GitLab at `git.studio.example.com`, open to the public internet. Marcus, who holds the Owner role in the studio's Claude organization, has a personal access token ready for Claude's GitLab account and needs a place to enter the server's address.

The Claude Tag GitLab connector takes the address in its setup form. Marcus goes to **Organization settings > Claude Tag**, selects the **Claude's connectors** tab under **Claude's access**, clicks **Add**, then searches for **GitLab** and selects it. In the **Connect GitLab** form, he opens the **Advanced** tab and adds `git.studio.example.com` under **Allowed websites**. He pastes the token into **Claude’s personal access token** and clicks **Connect**.

This works because the studio's self-managed instance is reachable from the public internet. In an Anthropic-hosted environment, an instance on a private network without a public address can't be connected.